A travel-itinerary service calls Claude and also fetches forecasts from a weather provider. Its developer hears that the HTTP library under the `anthropic` Python SDK changed in 1.x, and he is about to run a find-and-replace across the whole repository.

A blanket replacement does too much. Version 1.x moved its HTTP layer from `httpx` to `httpx2`, the maintained, API-compatible fork with the same classes and behaviour. The change matters only where `httpx` objects are handed to the SDK.

He lists the candidate modules first:

```bash
rg -n -F -e "import httpx" -e "from httpx" src/
```

Then he classifies each hit. A module that builds `httpx` objects and passes them to the Anthropic SDK may need to switch to `httpx2`. The weather module calls another service with `httpx`, so it is unrelated and stays as it is. The project keeps `httpx` declared for that use.